A daily limit applies to risk detection in self-hosted Claude Managed Agents, and its value is $2,000 USD at list prices. Risk detection checks review sessions by calling Claude Haiku 5.5, and when their spend for the day reaches that amount, the checks stop. Administrators who want lower spend have a separate control: they can select fewer agents to review.